# Pull request: collect a transcript and tool log from a Claude Managed Agents session

**Scope.** Anthropic Python SDK, Claude API, Claude Managed Agents (beta, header `managed-agents-2026-04-01`). A session is a running agent instance, and events are the messages that pass between it and our application.

**Change.** The handler now stores the agent's text and the names of the tools it calls, so that callers can inspect them afterward. `client` and `session` already exist.

```python
text_parts, tools_used = [], []

with client.beta.sessions.events.stream(session.id) as stream:
    client.beta.sessions.events.send(
        session.id,
        events=[
            {
                "type": "user.message",
                "content": [
                    {
                        "type": "text",
                        "text": "Create a Python script that generates the first 20 Fibonacci numbers and saves them to fibonacci.txt",
                    },
                ],
            },
        ],
    )
    for event in stream:
        match event.type:
            case "agent.message":
                for block in event.content:
                    if block.type == "text":
                        text_parts.append(block.text)
            case "agent.tool_use":
                tools_used.append(event.name)
            case "session.status_idle":
                break
```

**Points for reviewers**

1. The `send` call is indented under the `with` statement on purpose. The pattern is to open the stream first, send second, and iterate third.
2. Prose from the agent comes in `agent.message` events. Each has a `content` list, and `block.text` is taken only from blocks whose `type` equals `"text"`.
3. A tool call shows up as its own `agent.tool_use` event, where `event.name` identifies the tool.
4. The `break` belongs to `session.status_idle`, the event that signals a finished agent.

**What to expect.** One user message can produce several tool calls. For this Fibonacci request, a coding agent on `claude-opus-5-6` writes the script, runs it in the sandbox, and then checks `fibonacci.txt`. The resulting log should look similar to `["write", "bash", "bash"]`, with text before, between and after those calls.